**What condition should flip a row to "done" in my Claude Academy report?**

*A colleague said to look for the badge timestamp, since that's what learners get at the end.*

Use the status, not the badge. In an enrollment from the Admin API (one member's record in one course), the member finished when `status.type` is `completed`. A finished course's status looks like this, with the time in `completed_at`:

```json
"status": {
  "type": "completed",
  "completed_at": "2026-10-08T18:04:00Z"
}
```

Your colleague's approach would miss real completions for two reasons: some courses have no badge at all, and a badge can be deleted or revoked. The enrollments endpoint serves Claude Enterprise organizations, apart from those with HIPAA readiness enabled.